**Design note: what the linking screen should tell customers**

This note covers the screen shown before the "Link your Claude organization" button in an app that offers Anthropic's linked billing. The feature is in beta. A customer links its Claude Console organization through OAuth, the platform runs Claude for it, and Anthropic bills the customer directly.

**State where requests run.** A customer may expect that linking its organization brings that organization's protections along. It doesn't. Billing goes to the customer, but the requests execute in the platform's organization. A business associate agreement (BAA) that the customer holds has no effect on linked requests, and neither do its encryption keys or retention settings. Zero data retention is one of those retention settings, and it doesn't carry over either.

**State who can't link.** While the beta lasts, linking isn't available to customers with HIPAA, FERPA, or CMEK requirements. The platform should not link a customer that needs any of that coverage, so the screen names all three before the button appears.

**State what happens when funds run out.** If nothing on the customer's account can pay for linked usage, its requests may be refused. Adding funds may not fix this at once, because a purchase can take some time to apply. The screen says so in one sentence, and the app's billing error message repeats it. This also matters for new customers, who can create a Console organization during linking, add credits, and come back to finish.

**State which features bill the customer.** When only some features are customer-paid, the screen lists them and avoids saying that all Claude usage is billed to the customer's organization.